**`fork` versus `params` when thinking blocks are present**

`fork`, a method of the SDK message thread helper (message threads are a beta Claude Messages API feature), keeps the conversation's `thinking` and `redacted_thinking` blocks. This matters when a new thread is started to change `system` or `tools`. On models such as Claude Opus 5.6 and Claude Sonnet 5.6, that change makes the existing blocks invalid, and the create request can return a 400. To leave them out, start the new thread from the helper's `params` with those blocks removed from `messages`. The model then answers without the earlier reasoning.